The competitive intelligence workflow in Anthropic's "Building Effective AI Agents" guide is a hypothetical example of a collaborative multi-agent system, deployed by a strategic consulting firm. Pricing, product, marketing, financial, social media and strategic intelligence agents divide monitoring responsibilities to avoid duplication and share findings in real time. All of them cross-reference discoveries to identify contradictions, then synthesize insights collectively. A report agent develops the final competitive landscape analysis, which is delivered to the client.